A podcast-editing service made a management key in spring to pull cost reports. In autumn the team turned on activity records for its Claude Console organization and pointed a new weekly digest at them, reusing the spring key. Cost reports still work, yet the digest can't read any events.

The order of steps is the cause. A Console Admin API key can read the Activity Feed, the Compliance API's organization-wide activity events, only if the Compliance API was enabled before the key was created. The spring key predates that, so it can't read the feed.

The fix is to replace it. With the Compliance API now enabled, someone with the admin role opens `platform.claude.com/keys/admin-keys`, clicks **Create admin key**, and stores the new `sk-ant-admin01-` secret for the digest. A token with the `org:admin` scope is no substitute, because tokens don't read the feed.